**Security (category 3)**

The security category of the Eight-Category Launch Review Framework, in Anthropic's product-legal plugin, asks "New attack surface?" It checks for new endpoints, new data at rest, new access paths and new auth requirements. A UI-only change with no backend is auto-skipped, but the framework warns to confirm that it really is UI-only: a "UI change" that adds a new API call does not qualify. Security is described as "Not legal's call alone." The security team is looped in, and legal's role is ensuring that the security review happened and that any findings are addressed.